**`CLAUDE_CODE_OTEL_HEADERS_HELPER_DEBOUNCE_MS` in Claude Code**

`CLAUDE_CODE_OTEL_HEADERS_HELPER_DEBOUNCE_MS` sets the interval at which Claude Code refreshes the dynamic headers used for its OpenTelemetry export. The value is given in milliseconds. Its default is 1740000, which equals 29 minutes. An example of another value is `900000`, which shortens the refresh interval to 15 minutes.

```bash
export CLAUDE_CODE_OTEL_HEADERS_HELPER_DEBOUNCE_MS=900000
```